On her second day with a team that makes a trivia night question generator, a junior engineer reads the Messages API calls and gets curious. If Claude can skip reprocessing the long instructions on a repeat call, she reasons, a copy of the text must be saved somewhere.

The calls use prompt caching, enabled with `cache_control`, and what it keeps is not the text. Prompts and Claude's outputs are not stored. KV cache representations and cryptographic hashes are held in memory for the cache TTL, which is the entry's lifetime, and are promptly deleted after expiry. That lifetime is 5 minutes by default, with a 1-hour duration available at additional cost. Prompt caching is eligible for zero data retention (ZDR), with one qualification: restrictions apply to Covered Models, so the eligibility should not be read as unconditional for every model.